`x-api-key` is the header that carries the Admin API key when cURL calls the Claude Code Analytics API, the Admin API endpoint for an organization's daily Claude Code metrics. The key is read from the shell variable `$ANTHROPIC_ADMIN_KEY`, and the header `anthropic-version: 2026-10-21` is sent next to it. The query parameters `starting_at`, `limit` and `page` are not headers; they are written into the URL.

```bash
curl "https://api.anthropic.com/v1/organizations/usage_report/claude_code?\
starting_at=2025-09-08&\
limit=20" \
  -H "anthropic-version: 2026-10-21" \
  -H "x-api-key: $ANTHROPIC_ADMIN_KEY"
```